Three early checks can each produce a DENY verdict before any repair pricing in the desk_agent eval's auto claims procedure: whether coverage was in force (9.1), whether an exclusion applies (9.2), and whether the policy carries the coverage that responds (9.3). After those come the adjusted repair cost (9.4) and then the total loss test (9.5). This sequence begins the Desk Settlement Procedure, Section 9 of the manual for the invented insurer Acme Insurance in Anthropic's claude-cookbooks latency cookbook.